The director of a community theater oversees a production crew and a box office team. She wants each group's notes kept apart and wants board members to read the budget note without changing it. She would also like to know whether a paragraph came from a person or an AI.

Jetpost, a Claude marketplace plugin that acts as a shared inbox for a user, their team and their AI, covers these needs under workspaces and permissions. Users can organize notes by team, so the crew and the box office each get their own grouping. They can control who can view, comment or edit, so the board can be given the ability to view. They can also see who wrote what. Jetpost's listing names three possible authors: the user, a teammate or an agent.